Rating Claude's replies in the Claude tab of Claude Desktop came with v20.3155.1 on 2026-12-24. The organization's collector receives every rating together with the text that the person typed, and this happens regardless of the value of `otlpContentCapture`. In that release, rating was tied to a log level setting: it was available at any level other than `off` of the managed configuration key `otlpDesktopLogLevel`.